**Choosing a command in the Zyte Web Data plugin**

The Zyte Web Data plugin for Claude Code covers web scraping from one end to the other, with the Zyte API powering the workflow. Its marketplace listing names schema definition, site exploration, code generation, testing and deployment as the ground it covers. A user can run the guided workflow or call individual stages as standalone skills. In what follows, a schema is the description of the fields to extract, and a spider is the Scrapy program that crawls the site.

**Starting with only a URL and a goal.** Use `/scrape`. It takes the address of the site followed by a description of the data wanted:

```
/scrape https://books.toscrape.com extract book titles, prices, and ratings
```

**Needing only a schema.** The standalone skill `/scrape-define` builds one.

**Wanting to examine a site.** For exploring and validating a website, the skill is `/scrape-spec`.

**Needing extraction code.** Run `/scrape-codegen`, which generates it.

**Holding a finished spider.** `/scrape-deploy` deploys it to Scrapy Cloud for scheduled, monitored crawls.

| Goal | Command |
|---|---|
| Guided run from a URL and a description | `/scrape` |
| Build a schema | `/scrape-define` |
| Explore and validate a site | `/scrape-spec` |
| Generate extraction code | `/scrape-codegen` |
| Deploy to Scrapy Cloud | `/scrape-deploy` |